**Login page button for signing in with Claude**

The login page Claude button is a required part of adding Claude as a sign-in option to a remote MCP connector with a Verified listing, a feature that is in beta. It goes on the login page of the connector's authorization server, next to the other login options that the product offers. While the connector's OAuth app in the Claude Console is in testing, the button should appear only to test users. It is shown to everyone before the sign-in option is submitted for review.